Before closing his workstation for lunch, a game developer named Felix pressed Ctrl+C in the terminal that was serving his coding sessions. Now the sessions on his phone don't answer, and he fears they're gone.

He had stopped `claude remote-control`, the Claude Code server that makes local sessions available to claude.ai/code and the Claude app. Its sessions stop responding once it exits, but Claude Code doesn't archive them, on two conditions: no other `claude remote-control` was running in the same directory, and he didn't start this one with `--no-create-session-in-dir`.

From that same directory, one of these commands restores them:

```bash
claude remote-control
claude remote-control --continue
claude remote-control --session-id <id>
```

The first serves his sessions again. The second restores only the session the server started with, and the third only the session with that ID.